**Can sandbox code create a memory store over the Claude API?**

I'm new to this. I wrote a setup script that my Claude Managed Agents `limited` cloud sandbox runs, and creating a memory store gave me a 403. Did I get the request wrong?

**Answer:** Look at how the message begins. If it reads `Requests sent from a sandbox with restricted network access are not allowed to create, change or delete memory stores or memories.`, the request was refused for where it came from. Managed Agents (beta) returns that 403 for memory store, memory, or memory version requests from a `limited` sandbox that make a change. Requests rejected because another organization owns the key get different text, starting `This credential's organization is not allowed from this sandbox or network.` Either way, run that step outside the sandbox.